For a look at only the documents under one path prefix in a Claude Managed Agents (beta) memory store, the filter is `path_prefix`, and `depth` is a second filter on the same call. A memory store is workspace-scoped memory that survives across sessions, and its text documents are called memories. Each returned item is either a `Memory` or a `MemoryPrefix`. The call is ListMemories, sent with the beta header `agent-memory-2026-07-22`:

```http
GET /v1/memory_stores/{memory_store_id}/memories
```